Two installations of a ski-resort staffing assistant exist, one keeping secrets on AWS and one on Google Cloud. Each is a self-hosted Claude Managed Agents server. The developer plans to paste the AWS block for vault credentials into the Google Cloud settings and change only the type.

That copy would be wrong in two places, because the location setting and the prefix rule differ. AWS Secrets Manager requires the AWS Region that holds the secrets and a prefix ending in `/`:

```yaml
secret_store:
  type: aws_secrets_manager
  region: us-west-2
  prefix: staffing/
```

Google Cloud requires the ID of the project that holds the secrets and a prefix ending in `-` or `_`:

```yaml
secret_store:
  type: gcp_secret_manager
  project: resort-ops
  prefix: staffing_
```

`secret_store.region` applies to `aws_secrets_manager` only, and `secret_store.project` to `gcp_secret_manager` only. The prefix begins the name of each secret that the server creates.